**I'm filling in Workload Identity Federation variables for the MCP tunnels setup binary. Surely it needs a service account ID as well?**

It doesn't. For MCP tunnels on Claude Platform (research preview), the setup component derives the service account from the federation rule. That means `setup init`, the command that attaches to or creates a tunnel and retrieves its token, does not require you to set `ANTHROPIC_SERVICE_ACCOUNT_ID` separately.

You identify the rule through `ANTHROPIC_FEDERATION_RULE_ID`. Along with it, provide `ANTHROPIC_ORGANIZATION_ID` and exactly one of `ANTHROPIC_IDENTITY_TOKEN_FILE` or `ANTHROPIC_IDENTITY_TOKEN`. The command also reads `ANTHROPIC_WORKSPACE_ID`, but that variable is optional.